`terraform plan`, run on a schedule, catches drift in resources that the Anthropic Terraform provider manages. Drift means changes made outside Terraform. A second command, `terraform plan -refresh-only`, should run on the same schedule alongside the ordinary plan, so the scheduled check consists of both:

```bash
terraform plan
terraform plan -refresh-only
```